# How to verify a Claude Code session on Claude Models on Google Cloud (Anthropic managed) with `/status`

The `/status` command at the Claude Code prompt shows how a session is configured. When Claude Code uses Claude Models on Google Cloud (Anthropic managed), the Claude API that Anthropic runs through your Google Cloud project, it helps with three jobs.

## Confirm that a variable change took effect

Restart Claude Code whenever you change an environment variable. Run `/status` in the new session and check that it reflects the change.

## Confirm the project and workspace

These lines matter when `Google Cloud authentication failed` remains after you refresh your credentials.

1. Read the `GCP project` line. If it names another project, or no such line exists, set `ANTHROPIC_GOOGLE_CLOUD_PROJECT` to your project ID.
2. Read the `Workspace ID` line. If it shows an ID other than yours, set `ANTHROPIC_GOOGLE_CLOUD_WORKSPACE_ID` to your workspace ID.
3. Restart Claude Code after either edit.

## Confirm that auto mode checks are running

Claude Code's default in auto mode is to ask Claude Models on Google Cloud (Anthropic managed) to check Claude's actions before they run. To confirm this for the main conversation over a direct connection:

1. Use Claude Code v2.1.319 or later.
2. Send a prompt in auto mode.
3. Wait until the reply arrives.
4. Run `/status` and find the **Auto mode server** row, which should read `Enabled`.

A session that connects through a gateway or proxy uses a different test, which the Claude Code documentation describes under "Debug auto mode checks".